Launching the server in an MCPB bundle, which packages a local stdio MCP server with its runtime, takes an executable, an argument array and any environment variables. Manifest schema v0.4 records them as `command`, `args` and `env` under `mcp_config`. For Node the values are:

```json
"command": "node",
"args": ["${__dirname}/server/index.js"]
```

The variable `${__dirname}` resolves to the unpacked bundle directory. Next to `mcp_config` sit `type`, which is one of `"node"`, `"python"` and `"binary"`, and `entry_point`, a purely informational relative path to the main file. All three belong to the manifest's required `server` block.